**Reading a compaction edit by what it leaves out**

The shortest way to turn on threshold compaction in the Claude Messages API is a one-key object in `context_management.edits`, sent with the beta header `compact-2026-01-12`. Threshold compaction is the beta feature in which the API summarizes older conversation context by itself once input tokens reach a set level.

```python
context_management={"edits": [{"type": "compact_20260112"}]}
```

Only `type` is mandatory, and it must be the string `"compact_20260112"`. Each of the three absent fields still takes a value, so this small object makes three decisions.

An absent `trigger` (an object) decides the timing. The API treats it as `{"type": "input_tokens", "value": 150000}`, so summarization begins at 150,000 input tokens. A developer who wants another point writes the object out with a different `value`. That number has a floor of 50,000 tokens, and `input_tokens` is the sole trigger type available.

An absent `instructions` (a string, `null` by default) decides the wording of the summarization prompt. The model's own default is used, and that text is not the same for every model. What the defaults share is a purpose and a format: Claude is told to record what it needs to carry the task into a future context window and to enclose it in `<summary></summary>` tags.

An absent `pause_after_compaction` (a boolean) is read as `false`, which means the API writes the summary and proceeds to the rest of the response in the same request. Setting it to `true` stops the API after the summary step. The application can use that gap to add content blocks, such as recent messages it wants preserved or messages that carry instructions, before the response continues.